**Reviewing a colleague's hillclimb eval report, I see a WARNING badge on one variant. Was it dropped from the comparison?**

It was not. The badge appears when a variant in the hillclimb state (schema v2) has a `suspicious.note`. Hover over the badge in `report.html` and the note's text is displayed, which tells you what concern was recorded. On the variant, the field looks like this:

```json
"suspicious": {"note": "Scores jumped after the prompt began echoing rubric wording."}
```

The flag is purely visual. It does not exclude the variant from tables or charts, so that variant's scores still sit beside the baseline and the other variants. Read the note before trusting its numbers, since the report itself keeps displaying them.